**Q: First time trying Claude's asynchronous batch processing from Java. What does a minimal submission look like, and what do I get back?**

Call `client.messages().batches().create(...)`, the Java SDK's method for creating a batch in the Message Batches API. Three builders nest: the batch, each request with its custom ID, and that request's parameters.

```java
import com.anthropic.models.messages.batches.BatchCreateParams;
import com.anthropic.models.messages.batches.MessageBatch;

MessageBatch batch = client.messages().batches().create(BatchCreateParams.builder()
    .addRequest(BatchCreateParams.Request.builder()
        .customId("request-1")
        .params(BatchCreateParams.Request.Params.builder()
            .model("claude-opus-5-6")
            .maxTokens(16000L)
            .addUserMessage("Summarize climate change impacts")
            .build())
        .build())
    .build());

System.out.println(batch.id() + " " + batch.processingStatus());
```

The return value is a `MessageBatch`, not Claude's answer. Keep `batch.id()`, since you need it to check on the batch and fetch results later. `batch.processingStatus()` reports where processing stands.